A PHP web application calling the Claude API could adopt an Anthropic client library from August 27, 2025, and a C# service could do so from September 8, 2025. Both libraries launched in beta. On GitHub, `anthropics/anthropic-sdk-php` holds the PHP SDK, and `anthropics/anthropic-sdk-csharp` holds the C# SDK.